Some preferences should hold every time an application is used: one-line bullets in PowerPoint, a firm's own number formatting in Excel, or a flag on any cell that references a hardcoded assumption. Such standing, app-level rules can be entered a single time and then take effect with no further prompting, and Claude can assist in drafting or revising them. In Anthropic's Claude for Excel and Claude for PowerPoint add-ins, this feature is called instructions.